**Q: What should I have ready before opening a new matter with `/corporate-legal:matter-workspace new <slug>`?**

The command, from the corporate-legal plugin in Anthropic's claude-for-legal repository, runs a short intake interview that covers seven items. It asks for the client, meaning the party you represent or the internal business unit if in-house, and for the counterparty, of which there may be several. Matter type and confidentiality level come next. You then give key facts in 2–5 sentences: what the matter is about, who the stakeholders are and what is at stake. It also collects matter-specific overrides to the practice playbook, such as "client requires 24-month LoL cap not 12". The last item is the slugs, or short names, of any related matters.